Removing the OAuth scope used for refresh requests on an MCP (Model Context Protocol) OAuth vault credential takes an empty string in the Claude API:

```json
{
  "auth": {
    "type": "mcp_oauth",
    "refresh": {"scope": ""}
  }
}
```

Setting a new scope instead means sending it in `scope`, with a limit of 8192 characters. The same object can swap the stored refresh token through `refresh_token` (1 to 8192 characters) and update token endpoint authentication through `token_endpoint_auth`. That object is `auth.refresh`, part of the beta Update a Credential endpoint.